Finding a fifth laptop after four have already been compared does not mean rebuilding the table from scratch. The new product can go into the same Google Doc, and the comparison is updated to include it, so the list grows as more candidates appear. Asking for this in the same conversation is a standard follow-up in Claude in Chrome, the browser extension on paid Claude plans that created the comparison document in the first place.